**I thought the Drive integration was paid-only. And I'm on my company's Team plan now and can't even find it in my connectors. What's going on?**

It isn't limited to paid plans. The Google Drive connector is offered on every Claude plan: Free, Pro, Max, Ultra, Team, and Enterprise.

Team and Enterprise plans add one step. Google Drive stays out of a member's connector list until an Owner adds it for the organization, which would explain why you can't find it. Ask an Owner of your Claude organization to add Google Drive. After that, you still need to connect it yourself, because each member signs in with their own Google account.